**Q: I'm new to Claude's beta Models API and keep mixing up two type names. What's the difference between `BetaModelCapabilities` and `BetaCapabilitySupport`?**

They work at different levels. `BetaModelCapabilities` is the object that holds a model's capability information. `BetaCapabilitySupport` is much smaller: it answers whether one particular capability is supported, and its only field is a boolean named `supported`.

```json
{ "supported": true }
```

A value of `true` means the model supports that capability, and `false` means it does not. You will see `BetaCapabilitySupport` reused across the beta Models API, for instance as the type of the `high` entry in `BetaEffortCapability` and the `web_search` entry in `BetaServerToolsCapability`.